Planning and final review are moments where another model's judgment can help even though one agent handles the entire task. Claude Managed Agents (beta) covers this by letting the primary thread of a session, and no other thread, ask for guidance mid-turn without handing over the work. Each consultation is charged at the rates of the model being consulted. That model is the session's advisor, an option not available on Amazon Bedrock.